A week after blocking on-laptop sessions in Claude Desktop, Marcus, a help desk lead at a logistics company, walks past a developer who is running Claude Code in a terminal on her laptop. He files a ticket saying the policy is broken.

The policy is working as designed. The `disableDesktopLocalSessions` key in Claude Code's managed settings turns off Claude Desktop's local sessions, which run Claude Code on the user's computer, but three things stay outside its reach. A user can still run the Claude Code CLI on their own computer. Cowork sessions and Cowork scheduled tasks aren't covered. Cloud sessions aren't affected either and have their own switch: to turn them off, Marcus uses the **Cloud sessions** setting under Admin console controls.